Rosa moved from a Mac to a Debian laptop at her new job. The Claude desktop app is installed, and she has two small questions: how to open it, and whether Linux needs a different kind of login than she used before.

There are two ways to start the Claude desktop app on Linux, which is in beta. She can pick **Claude** in her application launcher, or type this in a terminal:

```bash
claude-desktop
```

She then signs in with her Anthropic account. The Linux app handles sign-in the same way as the macOS and Windows apps: either with a claude.ai subscription, or through an organization's SSO (single sign-on). Other arrangements, such as a Claude API key, Amazon Bedrock or an LLM gateway, are covered separately under Claude Desktop on 3P.